List endpoints in Anthropic's `ant` CLI auto-paginate, so a script working with Claude API resources often wants both a smaller result set and simpler output. Bounding the total happens inside `ant` itself, with no `head` in the pipeline. Simplifying the output to a bare ID on each line makes it suitable input for `xargs`. The flags responsible are `--max-items N` for the bound and `--transform id -r` for the IDs, shown here on Claude Managed Agents (beta) agents:

```sh
ant beta:agents list --max-items 3 --transform id -r
```